A developer at a game studio writes a small internal tool that uploads the team's answers to review cases into the S3 bucket it hosts for Claude data. Out of habit, the tool encrypts every upload under the studio's general-purpose KMS key.

In an Enterprise Frontier Safeguards (EFS) bucket, that habit makes the answers unusable: Anthropic cannot read a response encrypted under a different KMS key. Responses belong under `review-responses/` and must be written with the bucket's default encryption, so the tool should stop naming the studio's key.

The people writing responses also need the right permissions in their own IAM policies. Beyond their read access, those are `s3:PutObject` on `review-responses/*`, together with `kms:GenerateDataKey` and `kms:Decrypt` on the key that encrypts the bucket.